**A private server and an agent that needs it**

Your team keeps an MCP server on an internal network and wants an agent on Claude Platform to use it. The server stays where it is and remains yours to run; what you need is something that routes traffic to it. That routing is the job of an MCP tunnel. Because the feature is still in research preview, start by filling in the access request at `claude.com/form/mcp-tunnels`, and make sure at least one server is up, since the tunnel will not host one for you.